**`hooks module left out by acme-guard` in Claude Code's debug log**

`hooks module left out by acme-guard` appears in a user's Claude Code debug log when an organization's policy mod named `acme-guard` stopped the user's mod, a plugin that runs code, from loading. That happens, for example, when the mod calls `$.process.run` and the policy blocks it. The line also reaches the transcript in a session that hot-reloads a plugin directory. Before v2.1.326, the log shows `refused by acme-guard:` followed by the policy's reason instead.